# When the output of batched Claude requests becomes accessible

Two events can make the results of a batch of Claude requests accessible, and whichever occurs first counts. One is the completion of every message in the batch. The other is the passing of 24 hours. If all messages finish in 40 minutes, for example, the results can be fetched then. To learn when that moment has arrived, application code checks the batch's status by polling. The Message Batches API on Claude Platform delivers its output this way.